Devon sells phone cases and wants a six-second clip of a presenter saying one line. With a single photo and a single shot, he figures that a plain image-to-video model would be the simpler choice.

The QuickDesign skill's UGC video pipeline says that length is not a reason to leave Seedance 2.0 R2V (`seedance-2.0-r2v`, reference-to-video) for `seedance-2.0-i2v`. From the user's perspective, passing one `--reference-image` to R2V is functionally identical to passing `--image` to i2v. R2V also keeps the primitives that the pipeline depends on: `@Image1` labels, `--reference-audio` and multiple `--reference-image` inputs. The skill calls the move to i2v for a short clip "a downgrade with no upside."

It lists two situations for `seedance-2.0-i2v`: the user explicitly opts in, or `seedance-2.0-r2v` is not in the model registry. The default is never to be overridden silently.